# Reference: what `0` turns off in Claude Code, and where it stops working

Many Claude Code environment variables are opt-outs that take the value `0`. Several depend on the version, and some have exceptions.

| Variable set to `0` | What stops | Version |
|---|---|---|
| `CLAUDE_CODE_ARTIFACT_AUTO_OPEN` | The browser opening automatically when a new artifact is published | |
| `CLAUDE_CODE_ARTIFACT_COMMENTS` | Watching for artifact comments, plus the `Artifact` tool's reading of and replying to them | v2.1.221 or later |
| `CLAUDE_CODE_ARTIFACT_COMMENTS_AUTOREACT` | Claude replying on its own to comments sent to it | v2.1.228 or later |
| `CLAUDE_CODE_ARTIFACT_PUBLISH_EDITS` | Small changes to an artifact's local file during publishing | v2.1.300 or later |
| `CLAUDE_CODE_ATTRIBUTION_HEADER` | The attribution block at the start of the system prompt | |
| `CLAUDE_CODE_AUTO_MODE_SERVER` | Asking the server to review auto mode actions | v2.1.271 or later |
| `CLAUDE_CODE_BG_TASKS_REPORT_RUNNING` | Holding a running status past turn end | v2.1.269 or later |

The comments opt-out does nothing when `CLAUDE_CODE_DISABLE_NONESSENTIAL_TRAFFIC` has turned artifacts off.

The attribution block carries the client version and a prompt fingerprint. Removing it leaves caching on a direct Anthropic API connection unaffected, and some direct-connection setups keep it on auto mode classifier requests despite the `0`.

For server review, a direct connection to the Anthropic API needs v2.1.281 or later. From February 16, 2027, v2.1.345 or later ignores the `0` outside cloud sessions.

The status opt-out concerns non-interactive sessions: with `0`, the session tells its host it is idle at every turn end, even while background work is still running.